A server-monitoring agent checks its conversation size after every response from Claude and condenses the history immediately when it is too big. Sometimes that moment falls just after Claude asked to run a log query, and the condensing call fails with a 400.

On-demand compaction on the Claude API (beta header `compact-2026-09-04`), requested with `"compaction": {"type": "summarize"}`, returns a summary in place of a reply. The API rejects the request when the last `assistant` turn ends in a tool call that has no result yet. The developer reorders the steps: send that turn's tool results, then compact.

A second 400 can occur on a model with preserved thinking. Its message says a thinking block is `bound to a different conversation`, meaning a thinking block in the compaction request failed the prefix check. He handles that error in code first and compacts afterward.